Three colors on pages built by the Claude for Manufacturing plugin carry meaning and are kept out of branding altogether. In light mode they are #2E7248, #A8641A and #A93226, held in the CSS custom properties `--good`, `--warn` and `--critical` respectively. Each has a paired tint, named `--good-soft`, `--warn-soft` and `--critical-soft`. The plugin's artifact style guide, `shared/artifact-style.md`, labels this group the semantic colors.